Finding out which operations a Linux sandbox denied takes system call tracing, since bubblewrap has no violation reporting of its own. For a command run under Anthropic Sandbox Runtime (srt), every denied operation can be listed like this:

```bash
strace -f srt <your-command> 2>&1 | grep EPERM
```

Adding `-e trace=open,openat,stat,access` after `-f` narrows the trace to file operations, and `-e trace=network` narrows it to network operations. Denials appear as `EPERM` errors, and the tracer that the srt README suggests for catching them is `strace`.